# How to build a Conda environment for scvi-tools and open it in Jupyter

Anthropic's Bio-Research plugin, in the GitHub repository anthropics/knowledge-work-plugins, has an scvi-tools skill. One of the skill's reference files, `environment_setup.md`, covers installing scvi-tools and configuring its environment. These steps follow the Conda route, which the file marks as recommended.

**Step 1: Create the environment and install the packages.** The environment is named `scvi-env` and runs Python 3.10. The PyTorch line provides GPU acceleration, which the file recommends for large datasets. The last line brings in two common dependencies, scanpy and leidenalg.

```bash
conda create -n scvi-env python=3.10
conda activate scvi-env
pip install scvi-tools
pip install torch --index-url https://download.pytorch.org/whl/cu118
pip install scanpy leidenalg
```

**Step 2: Verify the installation.** Print the versions of the three main libraries and ask PyTorch whether it can see a GPU. The device name and the total memory in gigabytes are printed only when a GPU is available.

```python
import scvi
import torch
import scanpy as sc

print(f"scvi-tools version: {scvi.__version__}")
print(f"scanpy version: {sc.__version__}")
print(f"PyTorch version: {torch.__version__}")
print(f"GPU available: {torch.cuda.is_available()}")

if torch.cuda.is_available():
    print(f"GPU device: {torch.cuda.get_device_name(0)}")
    print(f"GPU memory: {torch.cuda.get_device_properties(0).total_memory / 1e9:.1f} GB")
```

**Step 3: Register a Jupyter kernel.** Install `ipykernel`, then register the kernel for the current user under the name `scvi-env` with the display name "scvi-tools". The file adds matplotlib and seaborn for interactive plots.

```bash
pip install ipykernel
python -m ipykernel install --user --name scvi-env --display-name "scvi-tools"
pip install matplotlib seaborn
```